With Microsoft Foundry (hosted on Azure), seven models can use the browser use tool through the Messages API. All of them come from the Opus, Sonnet, and Haiku families: Claude Opus 5.5, 5, and 4.8; Claude Sonnet 5.6, 5.5, and 5; and Claude Haiku 5.5. The tool gives Claude a way to navigate, read, and interact with webpages in a browser that your application runs. Microsoft Foundry (hosted on Anthropic) has a separate, longer model list for the tool.